**A beginner asks:** I want the files Claude produced in a chat, so I put the chat's ID into the generated-files path of the Claude Compliance API. Why did it answer with this?

```text
Invalid claude_gen_file_id format: 'claude_chat_01H5CWunD7RpVJ5bHa8RCkja'
```

**Answer:** That path expects a file's ID, and you sent a chat's. The 400 `invalid_request_error` echoes the value it rejected, so the `claude_chat_` prefix shows the mix-up.

File IDs are in the `generated_files` array of each chat message. For content or metadata, send them to the generated-file endpoints, `/v1/compliance/apps/chats/generated-files/*`. Those endpoints accept every ID in that array, both the `claude_gen_file_...` form and the `claude_file_...` form, so there is no need to sort by prefix first.